**Review Comments on a Draft Plan for Using AI in a Lab**

A postdoc's draft is reviewed here against the Claude Academy course AI Fluency for Scientists (beta).

> "I have never used AI, so training is probably beyond me."

The course requires no AI experience. It is written for working life scientists of the bench, computational and clinical kinds.

> "Adopting AI means giving it my projects entirely."

Working with AI doesn't mean surrendering the whole job. For every piece of work you choose which parts you keep and which parts go to the AI. The course calls making that choice well *delegation*.

> "We should settle on the best arrangement and apply it everywhere."

The course offers five roles: you at the front, you in the middle, you at the back, you running the system and you calibrating the system. It says that no role is best. Revise the plan so that the role follows from the work at hand and from where your judgment counts most.

> "If the AI runs every step, errors are its responsibility."

Strike this line. You remain accountable for the work whichever of the five roles you take.

> "For new ideas, I'll ask the AI first and react to what it says."

Reverse the order for tasks where the thinking is the point. The course's advice is to think on your own first and bring the AI in afterward. Doing so lets you see things the AI can't, and it leaves you better placed to judge the answer you receive.